A coding agent that returns good answers but takes more turns than necessary may be running independent tool calls one after another. Each surplus turn spends tokens, adds a round trip to the Claude API, and lengthens the wall-clock time a user waits. The quality of the answer does not change. On Claude Fable 5.1 this is the one-call-per-turn pattern, which might occur in coding and computer-use loops whose next independent calls are implied by the task and not explicitly requested.